**Q: I fixed a bug in `MessageContentAggregator` in the Anthropic C# SDK. Is there anywhere else I should look before opening the PR?**

Look at `BetaMessageContentAggregator`. A lot of the SDK's hand-written logic exists twice, once for the stable API and once for beta. Another such pair is `AnthropicClientExtensions` and `AnthropicBetaClientExtensions`.

The platform packages duplicate plumbing too. Request validation and URL rewriting exist for both Bedrock and Vertex, and SigV4 signing is implemented in both `Anthropic.Aws` and `Anthropic.Bedrock`.

For this reason the repository's CLAUDE.md warns that a fix usually needs applying to every copy. Before asking for review, check whether the code you changed has a stable, beta or platform counterpart with the same bug.